**Overriding tracing environment variables for a Java process that calls Claude**

A tracing setting that comes from the environment can be overridden in the Anthropic Java SDK without editing the environment variable itself. System properties rank above environment variables, so defining the property wins. This also explains a case where a changed variable appears to do nothing: a property may already be set. Three OpenTelemetry properties have this precedence:

- `anthropic.openTelemetry`
- `anthropic.openTelemetryTracesContentMode`
- `anthropic.openTelemetryTracesMaxContentBytes`